To learn exactly how much compute one model will use at a chosen duration and resolution, pass the model slug with `-d` and `-r`:

```bash
quickdesign cost <slug> -d <duration> -r <resolution>
```

Without arguments, `quickdesign cost` prints all models grouped by category, and `quickdesign cost --category video` restricts the list to video. Finding out which models are currently active takes `quickdesign video models` for video and `quickdesign image models` for image editing. All of these belong to the QuickDesign CLI, which the QuickDesign skill teaches Claude to use.